For a house move, `claude-opus-5-6` sends a removals company's booking assistant four requests in one turn: check truck availability, check crew availability, reserve the truck, and email the confirmation. The developer assumes that requests arriving together must be launched together, and worries about the email going out before the reservation exists.

Parallel tool use on the Claude API imposes no such duty. A response may hold several `tool_use` blocks, but the API prescribes no execution order. The code may run them concurrently, one by one in the order they appear, or in a combination. Here it can check both availabilities at once, then reserve, then email. All four `tool_result` blocks go back in the next user message.

The computer use tool and browser use tool are stricter: several of their member tool calls in one turn must run sequentially, in order, stopping at the first failure.